An independent filmmaker has an idea for a short film about a lighthouse keeper. She is tired of moving between separate tools, one for still frames and another for moving shots, and she wants to adjust the look of a scene without leaving the place where she made it.

According to its Claude Marketplace listing, Higgsfield AI is built for working this way. The listing says a user can turn an idea into a film or campaign in one place, generating the visuals and refining them along the way. It also says that videos and images are created with leading generative models in one workspace. For the filmmaker, this means producing a still of the lighthouse, reworking it, and generating video inside Higgsfield as the idea develops. A marketer developing a campaign would follow the same generate-and-refine pattern.